A solo lawyer has just installed a set of privacy tools and wants to see what they produce before spending any time on setup. She has a feature description from a client and no configured profile.

The use-case-triage skill in the privacy-legal plugin of Anthropic's claude-for-legal repository has a provisional mode for this case. The skill decides whether a processing activity needs a privacy impact assessment (PIA). When the practice profile is missing or still holds placeholders, the skill offers the option to say "provisional." If she says it, triage runs normally on four generic defaults: middle risk appetite, lawyer role, US jurisdiction (the CCPA plus common federal sectoral baselines), and no playbook.

Having no playbook means the classification comes from general privacy-law principles. It is not matched against her configured commitments, since none have been configured.